# Glossary for Claude Managed Agents Session Operations

These entries cover Claude Managed Agents, a beta feature that uses the header `managed-agents-2026-04-01`.

**Session.** A stateful resource in which an agent receives and performs work. Its `status` takes one of the four values defined below.

**Transcript.** The stored record of a session. It persists until the developer deletes it. Managed Agents is not eligible for ZDR; the single exception is self-hosted Managed Agents under Legacy ZDR.

**`idle`.** The agent is waiting for input, such as a user message or a tool confirmation. A session created without `initial_events` begins here, and a session that completes its work arrives here too.

**`running`.** The agent is actively executing.

**`rescheduling`.** A transient error has occurred, and the session is retrying automatically.

**`terminated`.** The session has ended. Two causes lead here: an unrecoverable error, or archiving. Successful completion is not one of them, so a program that waits for `terminated` as its signal of success is watching the wrong value.

**Open workflow run.** A workflow run that has not ended, whether it is running or paused. A session can report `idle` while such a run is open, which means that `idle` on its own does not show that the work is done.

**Transient and unrecoverable errors.** The two kinds differ in outcome. A transient error produces `rescheduling` and an automatic retry, whereas an unrecoverable error ends the session as `terminated`.